**How to handle tool events in a Claude Managed Agents session**

An agent in Claude Managed Agents can reach three kinds of tools, and each kind has its own event type. Sorting them correctly tells your client when to watch and when to act.

1. **Built-in tools.** A call to a tool from `agent_toolset_20260401` appears as `agent.tool_use`, and its output follows as `agent.tool_result`.
2. **MCP tools.** These calls appear as `agent.mcp_tool_use`, with output in `agent.mcp_tool_result`. Like the built-in event, the MCP event includes `evaluated_permission`, whose value is `allow`, `ask` or `deny`, and both usually include `evaluation` too.
3. **Custom tools.** `agent.custom_tool_use` tells you that the agent invoked one of your custom tools. Check `evaluated_permission` on the event before doing anything, because that field tells you whether to run the call and reply with `user.custom_tool_result`.

Replies go to `POST /v1/sessions/{id}/events`. A `user.custom_tool_result` supplies the output of a custom call, and a `user.tool_confirmation` approves or denies a call that paused for approval. A session blocked on either reply shows `session.status_idle`, and its `stop_reason` explains the stop. The same event also fires when the agent wants a new `user.message` or when the session budget cap was reached, so read `stop_reason` before deciding what to send.

Avoid making idle your only trigger. With async tools, a call can be waiting on your client while no `session.status_idle` has been emitted.

Your replies normally come back on the stream as echoes. One case differs: a `user.tool_confirmation` for a call that closed first is not echoed, so code that waits for that echo needs another way out.